A centralized, governed data platform that powers AI applications across every one of a company's solutions was the result of a shift that took place over ten years. Before it, the data teams operated in silos and concentrated mainly on vehicle valuations. Anthropic's case study describes this transition, over the decade preceding its publication, at Cox Automotive, an automotive services and technology provider that uses Claude.